# Decision Guide: Standalone or Connected Use of Claude's Sales Plugin

The Sales plugin in the Claude marketplace can be used in two ways. It can draw on a team's existing CRM (customer relationship management system), email, calendar and chat tools, or it can work from uploaded files and other input. Either way, its stated jobs are call prep, summaries and follow-ups, account research, deal and pipeline review, and writing the forecast.

**Choose standalone use when no tools are connected.** No command in the plugin requires a connection: every one works standalone with web search and the user's input. There are three ways to supply that input:

- pasting notes
- uploading CSVs
- describing the situation

The `/forecast` command shows how this works. Given a CSV or a description of the pipeline, it generates a weighted sales forecast with best, likely and worst scenarios. A seller who has deals in a CSV can upload the file, and a seller who has no file can describe the pipeline in words.

**Choose connected use when richer context is wanted.** Connections are made via MCP (Model Context Protocol), and the kinds of tools named for it are a CRM, a call transcription platform, enrichment tools and chat. According to the plugin's listing, each command "gets supercharged when you connect your CRM, email, and other tools."

**Summary of the choice.** Standalone use rests on web search plus whatever the user pastes, uploads or describes. Connected use adds context from the team's own systems to the same commands.